Owen, a field inspector, has two zip files on his new laptop: one he made on his old computer, and one a teammate made. Partway through importing, a question appears with two buttons, and he wonders whether the choice matters.

When you import an export zip file in Claude Desktop for Claude for Government, the app asks whether the file is your own export. For the file Owen made himself, he clicks **Import as my own**. His conversations then come along with their files and Claude's memory, and if his organization allows them, his saved skills, uploaded plugins, and scheduled tasks arrive turned off. **Import sessions only** is for a file that someone else made, such as the teammate's. Either file must come from the tenant he's signed in to, meaning his agency's Claude for Government deployment.